**Q: I expected `data` in the Claude Enterprise cost report to be a flat list of charges, but there's no dollar figure on the entries. Where is the cost?**

It is one level deeper. In the response of the legacy endpoint `GET /v1/organizations/analytics/cost_report`, each entry in `data` is a time bucket with three fields: `starting_at` (inclusive), `ending_at` (exclusive) and `results`, an array of cost rows. The amounts are on those rows.

You get one bucket per `bucket_width` interval, and intervals with no data still appear, with an empty list:

```json
{
  "ending_at": "2026-09-02T00:00:00Z",
  "results": [],
  "starting_at": "2026-09-01T00:00:00Z"
}
```

A bucket with data holds a single combined row without `group_by[]`, or one row per group, capped at the top 100 groups. The endpoint requires a Claude Enterprise plan and a `read:analytics` key. New integrations should use `GET /v1/organizations/analytics/cost`.